**Token counts that omit thinking blocks**

A Claude API token count can exclude thinking blocks from earlier turns when the counting call and the conversation are attributed differently. This can happen if the conversation was sent under a `passthrough` user profile ID, the kind of ID used for a company that buys API access from you, while the counting call names a different profile or none at all. To avoid that mismatch, put the conversation's own `uprof_` ID in the `anthropic-user-profile-id` header whenever you count its tokens.